**Four unrelated questions, four parallel spawns**

Imagine a request to compare four products, each needing its own pile of reading. In a Claude Managed Agents (beta) multiagent session, the intended outcome is four worker threads running at once, each holding a task that stands alone. The coordinator decides for itself when to use its delegation tools, so this guidance is given in words. The lead's `system` prompt says to hand each independent, reading-heavy question to "Web researcher", which is the `name` the worker agent was created with.